**What was Montgomery County Food Bank planning to do next with Claude?**

At the time of Anthropic's case study, the Texas food bank planned to extend its work with Claude over the coming months. It was adding a GPS routing system that year. President and CEO Scott Burns planned to use the Claude Fable model on the strategic plan, which he aimed to finish by year end. Burns wanted an estimated return for every fundraising and program effort, so that he could direct resources to where they reach the most neighbors. The case study presents these as plans and goals and reports no results for them.